Custom roles on the Claude Enterprise plan have eight admin permission areas: Identity & Access, Billing, Analytics, Privacy, User Management, Libraries, Directory management, and Claude Design Admin. Not every area offers both a View (read-only) level and a Manage (read and write) level. Analytics has View only. User Management, Directory management, and Claude Design Admin have Manage only. The remaining four areas offer both. All of them affect only members whose role is set to "Custom."